# Questions about the `/plugin` Errors tab in Claude Code

Typing `/plugin` inside a running Claude Code session opens an interactive panel, and its **Errors** tab lists plugin problems.

**What clears `Plugin "<name>" is on in project settings but isn't installed here`?**

An install followed by a reload. In your shell, run:

```shell
claude plugin install <name>@<marketplace> --scope project
```

Then type `/reload-plugins` in the session. The entry leaves the **Errors** tab, and the plugin shows up under **Installed**.

**The tab says `Path not found: <path> (hooks)`. Is my JSON invalid?**

That message is about a missing file. Both `Path not found: <path> (hooks)` and `hooks path not found: <path>` mean Claude Code found no file at `<path>`. You have two remedies: change the path, or put the file there.

**The tab is empty. Does that prove my plugin's hooks work?**

No. A load failure in the **Errors** tab is only one of the ways hook trouble appears. Hooks that load can still fail when they run, which you see in the transcript as `<hook name> hook failed` notices or as a blocking error. A hook can also load with no error and then not fire.

**Can I find a broken hooks file before my users do?**

For JSON syntax problems in `hooks/hooks.json`, yes. Before you publish the plugin, point the validator at its directory from your shell:

```shell
claude plugin validate <plugin-directory>
```